A review summary in a customer-held Enterprise Frontier Safeguards (EFS) bucket on Amazon S3 falls under two lifecycle rules at once. Its folder, `review-summaries/`, shares the schedule of `transcripts/`: current objects expire after the Terraform variable `transcripts_expiry_days`, and noncurrent versions last 3 days. Its key also starts with `review-`, the prefix that applies `review_expiry_days` to current and noncurrent versions alike, so the summary expires at the shorter of the two. The broad rule is `anthropic-efs-review-expiry`; the folder rules are `anthropic-efs-review-summaries-expiry` and `anthropic-efs-transcripts-expiry`.